Early stopping is a rare behavior of Claude Fable 5 that appears deep into a long session. In one form, the model ends its turn with a text-only statement such as "I'll now run X" and never issues the tool call. In the other, it asks permission although it has enough to proceed. Replying "continue" or "go ahead and do it end to end" is sufficient. A checkpoint instruction, which states when pausing for the user is appropriate, can be paired with this.